The `<svg>` element in the Claude button samples holds the Claude logo directly in the HTML. It sits inside the `<a>` element and comes before the button's words. Its attributes are `width="20"`, `height="20"`, a `viewBox` of `0 0 24 24` and `aria-hidden="true"`. With the path data shortened:

```html
<a class="claude-button" href="/auth/claude">
  <svg xmlns="http://www.w3.org/2000/svg" viewBox="0 0 24 24" width="20" height="20" aria-hidden="true">
    <path fill="#D97757" d="..."/>
  </svg>
  Sign in with Claude
</a>
```

The sign-in and Linked billing samples of Claude Platform OAuth (beta, subject to change) both do this.